**Three rate-limit headers on authenticated Compliance API responses**

`anthropic-ratelimit-requests-limit`, `anthropic-ratelimit-requests-remaining` and `anthropic-ratelimit-requests-reset` appear on Claude Compliance API responses once the API key has authenticated. In order, they give the per-minute request budget, the part of it left in the current window, and the RFC 3339 timestamp when the window resets and the full budget returns. Clients use them to ease off ahead of a 429. The values describe the shared budget, with two exceptions that can report their own limit: the Security posture endpoint and the remote session list requested with `order_by=updated_at`.